**Q: `model` is undefined on a subagent's `AgentInfo`. Same model as the parent, right?**

`undefined` doesn't mean that. In the TypeScript Agent SDK, `AgentInfo` describes a subagent that can be invoked via the Agent tool, and its optional `model` field has a separate value for "use the parent's model": the string `'inherit'`. The field can also hold a model alias or a model ID. When it is `undefined`, Claude Code picks the model in the subagent model order. Handle those cases separately:

```typescript
type AgentInfo = { name: string; description: string; model?: string };

function modelLabel(agent: AgentInfo): string {
  if (agent.model === undefined) return "picked in subagent model order";
  if (agent.model === "inherit") return "parent's model";
  return agent.model; // alias or model ID
}
```